# Decision Guide: Should This Task Become an Agent Skill?

Agent Skills are reusable Skills for Claude that encode an organization's workflows and expertise. The questions below draw on Anthropic's webinar "Agent Skills: Transform Claude from Assistant to Specialized Agent."

**1. Does the work call for a generalist or a specialist?**
The webinar describes Skills as the means of moving Claude from a conversational assistant to a specialized agent. By its account, that agent carries out complex, repeatable workflows shaped to specific needs and has access to the user's tools and processes. A need of that kind points toward a Skill.

**2. Does the task match one of the recommended categories?**
The webinar's guidance on when to use Skills covers three cases: a task that is specialized, a workflow that repeats, and a complex process with multiple steps.

**3. Does it resemble the examples Anthropic cites?**
Customer prep work and enterprise document creation are the two tasks the webinar names as work that Agent Skills can automate.

**4. How will the custom Skill be built?**
Three creation routes are covered: the Skill Creator, the API and Claude Code. The webinar offers hands-on guidance for creating Skills with them.

**5. Which design topics need attention?**
Scope, examples and composition are the areas for which the webinar supplies best practices on creating Skills.